**Q: Am I right that the manager review template in Anthropic's `performance-review` skill uses a three-level rating rather than a numeric score?**

A: Correct. In the human-resources plugin of anthropics/knowledge-work-plugins, the manager review template opens with the period and manager name, then an overall rating of Exceeds, Meets or Below Expectations. A Performance Summary of 2-3 sentences follows. After that come six more sections: Key Strengths, each with a specific example; Areas for Development, each with specific, actionable guidance; Goal Achievement, a table of goal, rating and comments; Impact and Contributions, describing the person's biggest contributions and impact on the team or org; a Development Plan; and a Compensation Recommendation. You produce it for a specific person with `/performance-review manager [employee]`.